Telling a known security finding from a new one across repeated scans is the purpose of `claudeSecurityPluginFindingId`, which the Claude Security plugin for Claude Code designs to remain constant from one scan to the next. The id appears in two machine-readable outputs. One is `CLAUDE-SECURITY-RESULTS.jsonl`, where each line is a JSON object. The other, meant for GitHub code scanning, IDE SARIF viewers and similar tooling, is the SARIF 2.1.0 log `CLAUDE-SECURITY-RESULTS.sarif`.